Amara follows several Model Context Protocol (MCP) proposals that matter to her company's product. She keeps a private list of who is behind each one and when it might be reviewed, pieced together from scattered comments.

The SEP review queue already records this. A SEP is a proposal for the MCP specification, and release managers maintain the queue at https://voting.modelcontextprotocol.io/p/seps. Each entry records:

- a link to the proposal
- the sponsoring group and its representative
- the sponsor, if one is assigned
- whether the request is for formal review or pre-review (early feedback before a proposal is complete)
- the readiness date, roadmap alignment and target review cycle

Amara can read those details directly from the entries. She treats the target review cycle as a target, since submission guarantees neither review time nor inclusion in a release.